Hundreds of mineral royalty leases sit in a land services company's archive, and a batch job now sends them to Claude for summaries. Reading the first fifty, a land manager notices that some open with the parties and others with payment terms. A few run to two pages, and one is so short that it skips the renewal option.

Two success criteria for legal summarization capture these complaints. Consistency applies when multiple documents are summarized: structure and approach should stay the same in each summary. Conciseness means condensing a document to its essential points without losing important details, so the two-page version and the one missing the renewal option both fall short.

The developer adds both criteria to the review checklist. Reviewers compare summaries with one another for consistency and compare each summary with its lease for conciseness.